**SEP-2596 and the revision support window**

SEP-2596, the Model Context Protocol's feature lifecycle and deprecation policy created on 2026-04-17, governs how individual features within a specification revision are retired. It sets no duration for how long Tier 1 SDKs must keep supporting a whole specification revision, which it treats as a distinct question. According to SEP-2596, that policy belongs in an amendment to SEP-1730, the proposal that defines MCP's SDK tiering system. It adds that the amendment should be pursued alongside SEP-2596 itself.